**Which push notifications exist for scheduled agents? I'd like our chat channel to light up without a loop hitting the API.**

Claude Managed Agents (beta, header `managed-agents-2026-04-01`) delivers two families of webhook events for scheduled deployments, so no polling is needed:

- **`deployment_run.*`** reports the outcome of each scheduled run: started, succeeded or failed.
- **`deployment.*`** reports lifecycle changes: created, updated, paused, unpaused, archived or deleted.

A `deployment_run.*` event carries the run ID as `data.deployment_run_id`. Pass that to the Python SDK to fetch the full record, including the `session_id` or the `error`:

```python
run = client.beta.deployment_runs.retrieve(run_id)
```

One gap matters for your channel. Runs started by hand with `client.beta.deployments.run(id)` send no `deployment_run.*` event, although they still write a run record that you can list.